**Why a deployed Claude Code policy may be ignored**

An administrator places `managed-settings.json` on a machine that also receives policy through MDM, and one of the two has no effect. This is the expected default: faced with several delivery mechanisms on a single machine, Claude Code selects one and disregards the rest. Having all of them take effect requires opting in, which changes how Claude Code combines its managed sources.